Lucía's event handler sorts incoming Claude Platform notifications into per-workspace channels. It ran for weeks, then crashed with a `KeyError` on `workspace_id` when a new kind of event came in.

The cause is a difference among the Claude API's beta webhook events. Session, vault, vault credential and memory store events carry both `organization_id` and `workspace_id` in their `data`. The `user_profile.*`, `external_key.*` and `external_storage.*` events have an `organization_id` but no `workspace_id` field at all.

Her Python handler should treat the workspace as optional and fall back to an organization-wide channel. Here the payload is parsed into a dict, and the two send functions are her own:

```python
data = event["data"]
workspace_id = data.get("workspace_id")
if workspace_id is not None:
    send_to_workspace_channel(workspace_id, data)
else:
    send_to_org_channel(data["organization_id"], data)
```

An `external_key.failed` event takes the second branch, while `vault.created` takes the first.